**Q: `ListConnectors` returned "No installed connectors found." So nothing's connected?**

Not necessarily. The portfolio-rebalance-review skill in Anthropic's Claude for Financial Advisors plugin warns that `ListConnectors`, the registry of connectors, can give that exact answer in a session that has several live, working connectors. In some clients it doesn't return data at all and renders a user-facing card instead.

For those reasons the skill lets Claude use `ListConnectors` to explain a gap but never to establish one. An empty result is to be read as unknown, never as "nothing is connected". The deciding check is whether a system's tools are in Claude's tool list or come back from a `ToolSearch` by that system's name.